A department director drafting an internal memo writes that the organization "becomes compliant" as soon as its Claude Enterprise setup is switched over. Tomás, an Owner helping prepare for the change, is asked to check the wording before it goes out.

The sentence overstates what Anthropic offers. For Claude products, "HIPAA-ready" has a specific meaning: the product is configured to support the organization's HIPAA obligations under its Business Associate Agreement (BAA) with Anthropic. Compliance remains the organization's own responsibility. That holds when the Primary Owner applies the unified HIPAA configuration, the Enterprise organization setting under which the BAA can cover chat, Claude Code, Cowork on members' computers and several cloud features.

Tomás rewrites the memo to say that Claude will be configured as HIPAA-ready under the BAA, and that the organization is still responsible for its compliance.